**Deleted chats reappearing in Claude Desktop on 3P**

When chats or projects that a user removed from Claude Desktop on third-party (3P) turn up again, a repeated import from claude.ai can explain it. Imported items deleted in the desktop app after one import are restored by the next, while the items the user kept are not doubled. This is the normal behavior of running Import, the claude.ai history copy under **Settings > Import & export**, a second time.